**If the callback in my mod's `$.clock.every` timer throws once, the timer is dead, right? And does each tick wake Claude up in Claude Code?**

Neither is the case. `$.clock.every` is the repeating timer in the Claude Code mods API, and an exception in its callback doesn't stop it. The error goes to the debug log, and the timer runs again at the next interval. If your background job seems to be doing nothing, look in the debug log for the error.

As for waking Claude, the callback runs outside any event. It keeps running between turns, and a tick doesn't start a turn. When the job finds something that needs Claude's attention, it has to start a turn itself with `$.prompt.submit({ text })`.